While hooking Claude up to his university department's Snowflake warehouse, Diego sees `*.snowflakecomputing.com` displayed in one of the form's boxes. He types that same text in, figuring it will cover whichever account he uses, and the setting won't save.

In Claude Tag's Snowflake connect form, the **Allowed websites** field shows `*.snowflakecomputing.com` only as a hint. It isn't a usable value, because a wildcard under `snowflakecomputing.com` can't be saved. The field needs the specific host of Diego's Snowflake account, in this shape:

```text
yourorg-youraccount.snowflakecomputing.com
```

Diego replaces the wildcard with his department's actual host, confirms that the programmatic access token from Snowflake is in the **Claude's programmatic access token** field, and clicks **Connect** to save the connector.